During code review at a greenhouse-monitoring company, a teammate proposes one more line for the container launcher: hand the container the host's main credential too, "in case it needs to log in."

That line should be rejected. A spawn script for self-hosted Claude Managed Agents (beta) does see `ANTHROPIC_ENVIRONMENT_KEY`, but the key stays on the host. It opens every session in the environment, and the agent's commands can read the worker's environment variables. The worker in the sandbox authenticates with the work item's secret instead, which requires `ant` CLI 1.32.0 or later (1.33.0 for memory stores). Only five variables go in:

```bash
exec docker run --rm \
  -e ANTHROPIC_SESSION_ID -e ANTHROPIC_WORK_ID \
  -e ANTHROPIC_ENVIRONMENT_ID -e ANTHROPIC_BASE_URL \
  -e ANTHROPIC_WORK_SECRET \
  -v "/host/outputs/$ANTHROPIC_SESSION_ID":/workspace \
  your-image
```

Any launcher that replaces `docker run` passes these same five, never the script's whole environment.